**`ant apply` and Terraform react differently to outside updates**

`ant apply` and the Terraform provider both manage a Claude Managed Agents (beta) agent from a definition you keep, and the new `model` object belongs in that definition. For `ant apply`, it goes in the agent's file. For Terraform, it goes in the agent's resource. An update made any other way has different consequences in each tool: the next `ant apply` refuses to run, while the next `terraform apply` changes the model back.